**How a small body limit lets prompts bypass an Inference hooks server**

A large prompt can reach the model with no inspection if the AI security server or its proxy refuses the request body. The refusal is treated as a webhook failure, and **Allow the request** failure handling lets the prompt through. Default limits of 100 kB and 1 MB fall well short, since Inference hooks (Claude Enterprise only) never truncate transcripts. Bodies usually remain below roughly 10 MB thanks to the context window, with a protocol ceiling of 64 MiB. The 100 kB default belongs to Express `express.json()`, and the 1 MB default is nginx's `client_max_body_size`.